Editing a file or resizing a machine: which one grows a self-hosted Claude Managed Agents server depends on how it was deployed. The need arises when dynamic workflows, the beta feature in which an agent's script starts many agents, often bring a server close to its default 128 workflow agents at once. A team that changes `requests.cpu` and `limits.memory` under `server.resources` in the server values file is following the Kubernetes method. A team that sizes the host is following the Docker Compose method.